Repetition, hedging, throat-clearing and meta-commentary can be cut from a part of a trial forecast report, and its prose has to be reshaped, but its facts stay fixed. All numbers, trial names, NCT ids, doses, timepoints, tables, citations, and figure references with their captions must survive the edit. Values and parameter names cannot be altered, substantive content cannot be dropped, and new facts cannot be introduced by an editor that works without tools. These limits on Claude come from `copyedit_section.md`, the copy-editing prompt in the Clinical Trial Forecast skill of Anthropic's anthropics/life-sciences repository.